**Making several Claude requests switch models together**

Some requests belong together, such as the turns of one chat, or a wider group that you want on the same model. After a refusal hands one of them to a fallback entry, the later ones can start directly at that entry. Give the group one shared object that remembers the entry's position. In the beta client-side refusal fallback middleware, that object is `BetaFallbackState`. C# code creates and applies it like this:

```csharp
var state = BetaFallbackState.Create();
using (state.Use())
{
    // requests that should move together
}
```